A file with mode `0600` is where Claude Code puts API keys and tokens on Linux. Windows also uses a file, protected by access controls inherited from the user's profile directory, while a Mac uses the macOS Keychain whenever it is available. These three platform-specific arrangements make up the Claude Code safeguard called secure credential storage.